Frustrated by zero reuse, the developer of an escape-room hint system flags yet another block of the prompt, then another. Nothing improves. The prompt opens with the team's remaining minutes, followed by the long puzzle walkthrough.

Extra markers can't fix this. In prompt caching on the Claude API, each `cache_control` marker caches the rendered prompt from its very first byte up to that marker. The countdown changes constantly and sits ahead of all of them, so it invalidates every one. When the order is right, most caching works for free, and when it is wrong, no number of markers helps.

The repair is to put the stable walkthrough first and mark it:

```json
"system": [
  {"type": "text", "text": "<puzzle walkthrough>", "cache_control": {"type": "ephemeral"}}
]
```

The remaining minutes then move to the end of `messages`, after the last marker.